**Which well-known files does an OAuth connector need?**

A backend developer is adding sign-in to an MCP server that customers will use as a Claude connector. His identity provider serves an OpenID configuration document but has no OAuth authorization server document, and he is about to hand-write the missing one.

He doesn't have to. For OAuth discovery, where Claude reads metadata about how to authorize with the server, a Claude MCP connector needs two endpoints working:

* `/.well-known/oauth-protected-resource` must return `200` with valid JSON.
* One of `/.well-known/oauth-authorization-server` or `/.well-known/openid-configuration` must also return `200` with valid JSON.

Only one of the last two is needed, so his existing `/.well-known/openid-configuration` is enough if it responds correctly. The protected resource document is required either way, so he should confirm both its status code and that its body parses as JSON.